When you configure a gateway credential for Claude Code while a claude.ai login is still saved, you need to know which one the session authenticates with. The `/status` command answers that by showing the active credential source. If Claude Code names two sources in a message at launch, that message is the auth-conflict warning, and the fix is to carry out the step it gives for your preferred credential.